**Two copies of Claude Code on one machine**

Claude Code appears in the Claude Desktop app as the **Code** tab, where each conversation is called a session. A local session is one that runs on your own machine. It doesn't use the `claude` command from your terminal. The Code tab runs a separate copy of Claude Code, which the desktop app downloads and updates and which carries its own version number.

The two copies can therefore be at different versions, and an update to one leaves the other unchanged. Upgrading the terminal's `claude` command does nothing for the Code tab. To move local sessions to a newer Claude Code, update Claude Desktop and then start a new session.

To read the version that a session runs, type this in a local Code tab session:

```
/status
```

The output has a row labeled **Claude Code**, with a value such as `2.1.286`.

That separate version number matters when an organization caps Claude Code with the `requiredMaximumVersion` setting. If the copy belonging to the desktop app is newer than the cap, local sessions fail, and the error details say that Claude Code is "newer than the maximum version allowed by your organization". The remedy lies with an administrator, who can either raise the limit to at least the Claude Code version named in the message or remove the limit.